**Changing the signing secret without logging anyone out**

Nadia, a security engineer, needs to replace the secret that her company's Claude apps gateway uses to sign session tokens, and she doesn't want three hundred developers signing in again. The `session.jwt_secret` field accepts an array, which allows a staged rotation that keeps existing sessions valid.

1. She generates a new secret, sets `session.jwt_secret` to an array with the old secret first and the new secret last, and rolls the deployment.
2. After every replica has restarted, she moves the new secret to the front and rolls again. New tokens now sign with the new secret, and old tokens still verify.
3. After every replica has restarted a second time, she waits the `ttl_hours` session lifetime plus a margin. Then she removes the old secret and rolls once more.